Building an address book of counterparties in TRES Finance can start from an XLSX workbook in which the unidentified, non-owned addresses are already collected, deduplicated and enriched, so that labelling them is the only job left for the user. Claude prepares that workbook when it follows a skill from the TRES Finance plugin for Claude Code. The skill responsible for this export is named `tres-export-3rd-party-contacts`.